Where did this output come from, and did the request work? A Python loop over the results of a Claude Message Batch can answer both for every item. The origin is in `result.custom_id`, and the outcome, such as `"succeeded"`, `"errored"`, `"canceled"` or `"expired"`, is in `result.result.type`. In Anthropic's end-to-end example, anything other than `"succeeded"` gets skipped, and `result.result.message` is read only for successes.

```python
for result in client.messages.batches.results(batch.id):
    if result.result.type != "succeeded":
        continue
    msg = result.result.message
    print(f"[{result.custom_id}] succeeded")
```